**Why a migrated task's permission mode can change**

A scheduled task that touches local folders or files can show one permission mode just after migrating from a cloud provider setup of Claude Desktop to Claude Enterprise, and a different one after being moved to the cloud. It lands in **Manually approve**. The switch comes with the cloud move and happens only in organizations that permit the second mode. Once moved, its runs read, edit and run commands on the task's files unapproved regardless of mode, though deletions need a person. The mode it switches to is **Automatically approve**.